On her MacBook, Lena has a sandboxed agent whose test scripts must talk to a local helper service through a socket file. The Python Agent SDK's `SandboxNetworkConfig` offers two options for this. `allowUnixSockets` (`list[str]`, default `[]`) is macOS only and lists the Unix socket paths that sandboxed processes can access:

```python
sandbox_settings = {
    "enabled": True,
    "network": {"allowUnixSockets": ["/tmp/helper.sock"]},
}
```

The broader option, `allowAllUnixSockets` (`bool`, default `False`), allows every Unix socket and, on Linux, VM sockets (`AF_VSOCK`) too.

A socket can lead to a system service that reaches outside the sandbox. If Lena added `/var/run/docker.sock` so her tests could start containers, she would effectively grant full host system access through the Docker API, bypassing sandbox isolation. She should allow only the sockets that are strictly necessary and understand what each one exposes.